# Incident review: a Python summarization worker that exited overnight

**What happened.** A queue worker built on the Claude Python SDK streamed summaries from the Messages API. Its only handler was `except anthropic.APIError`. One connection stalled partway through a stream, the exception escaped, and the process ended.

**Cause.** `APIError` covers error responses, error events in a stream, client timeouts, and connection failures before a response. It excludes a connection that drops or stalls in mid-stream, which raises `httpx2.TransportError` from `httpx2`, the SDK's HTTP library.

**Revised handler.** The lowercase functions belong to the worker.

```python
import anthropic
import httpx2

try:
    summarize(job)
except anthropic.EnforcedSpendLimitReachedError:
    pause_queue()
except anthropic.RateLimitError:
    requeue(job)
except anthropic.APITimeoutError:
    requeue(job)
except anthropic.APIConnectionError:
    requeue(job)
except anthropic.APIStatusError as err:
    if err.status_code == 402:
        alert_billing()
    else:
        raise
except httpx2.TransportError:
    requeue(job)
```

**Ordering.** An error code, which names one specific cause of an error, has its own class. Classes catch their subclasses, so the narrower one goes first: `RateLimitError` would otherwise absorb `EnforcedSpendLimitReachedError`. Likewise, `APITimeoutError` (the SDK stopped waiting) precedes `APIConnectionError`, which takes every connection failure before a response, client timeouts included. `APIStatusError` receives any error response or stream error event, and its `status_code` identifies statuses without a class, such as 402.

**Available for finer handling.** The `anthropic` package offers `BadRequestError` (400), `AuthenticationError` (401), `PermissionDeniedError` (403), `NotFoundError` (404), `ConflictError` (409), `ContentTooLargeError` (413), `UnprocessableEntityError` (422), `RateLimitError` (429), `GatewayTimeoutError` (504), and `OverloadedError` (529). `InternalServerError` handles every 5xx, such as 500, 504, and 529. The TypeScript SDK uses these same names as properties of `Anthropic`.